**`claudeCode.promptSuggestions`**

The `claudeCode.promptSuggestions` setting of the Claude Code VS Code extension decides whether a suggested next prompt appears in the prompt box after Claude replies. Its default is `true`, and it requires Claude Code v2.1.326 or later. Unchecking it disables the suggestions for new sessions and for sessions you reopen. While it is on, each suggestion uses a short background request that counts toward plan usage limits or API costs.